**Learning which fields a Jira Cloud issue accepts**

Which fields can be edited on an existing issue depends on screen configuration, and `GET /rest/api/3/issue/{keyOrId}/editmeta` reports them accordingly. A new issue is covered by two paginated calls. The types available in a project arrive under `.issueTypes` from `GET /rest/api/3/issue/createmeta/{projectKey}/issuetypes`. One type's required and available fields arrive under `.fields`, each with `key`, `name`, `required`, `schema` and `allowedValues`. The `jira-api` skill of Anthropic's Jira plugin (anthropics/claude-tag-plugins) advises making that second call ahead of any create: `GET /rest/api/3/issue/createmeta/{projectKey}/issuetypes/{typeId}`.